**Need Managed Agents deployments created in a date range. Are the endpoints of the range included?**

They are. `GET /v1/deployments`, the Claude API's List Deployments endpoint in the Managed Agents beta, has two optional date-time query parameters. `created_at[gte]` keeps deployments created at the given time or later, and `created_at[lte]` keeps those created at the given time or earlier. Both are inclusive, so a deployment created exactly at a boundary is returned. Here the brackets are percent-encoded in the URL:

```bash
curl "https://api.anthropic.com/v1/deployments?created_at%5Bgte%5D=2026-03-15T00:00:00Z&created_at%5Blte%5D=2026-03-16T00:00:00Z" \
    -H 'anthropic-version: 2026-10-21' \
    -H 'anthropic-beta: managed-agents-2026-04-01' \
    -H "Authorization: Bearer $ANTHROPIC_API_KEY"
```

Each parameter is optional, so you can send just one for an open-ended range.